**Which files `prependPlugins` and `appendPlugins` are read from**

`prependPlugins` and `appendPlugins`, the Claude Code keys that run managed plugins' mods before or after user-installed mods, have user or managed scope. Claude Code reads them from managed settings. It reads them from user settings (`~/.claude/settings.json`) only when two conditions hold: the machine has no managed settings or `managed-mcp.json` file, and the session's credential isn't a Team or Enterprise `/login`. In project settings, local settings, and a `--settings` file, both keys are ignored.